A new member of an investment committee has never heard of the company on next week's agenda. He wants to learn, without jargon, what it does today and how it got there.

The first two sections of the Task 1 (Company Research) document answer him. That document comes from the initiating-coverage skill, in the equity-research plugin of Anthropic's financial-services GitHub repository.

The Company Overview explains in plain English what the company does. It also covers how the company makes money (its business model), where it operates (its geographic presence), and how large it is in revenue, employees and customers.

The Company History covers the founding story (who, when, why, where), a timeline of major milestones, strategic pivots or transformations, key acquisitions, and recent developments from the last 1-2 years. Each of these two sections has a target of 800-1,200 words.